# Configuration review: a third-party Claude Desktop profile before the November 2026 rollout

A draft profile for a third-party (3P) deployment uses five settings: `organizationPluginsUrl`, a `fable` entry in `inferenceModels`, `disableDesktopLocalSessions`, `claudeCodeProcessWrapperEnabled`, and Deployment mode set to Third-party only. The review comments follow.

**`organizationPluginsUrl`: must change.** Version 4.23118.0 (2026-11-05) removed this key as a breaking change. Keeping it set does not help, since the plugins it installed no longer load. Offer the ones still wanted through `allowedPluginMarketplaces`.

**`fable`: check the gateway.** Since v4.23118.1 (2026-11-09), this entry asks for the newest Fable model unless the gateway's `/v1/models` lists an ID `fable` or a model tagged Fable. Requests can fail when that model isn't served. To select one model, do not replace `fable`. Keep it, and add an entry that has the exact model ID and `anthropicFamilyTier` set to `fable`.

**`disableDesktopLocalSessions`: incomplete.** Added in v4.23118.0, it ends on-device Code sessions, WSL included, and leaves only remote environments such as SSH. The draft omits `sshHostAllowlist`, which should be set too.

**`claudeCodeProcessWrapperEnabled`: confirm the launcher.** This v4.23118.0 key starts Code sessions through the `processWrapper` launcher in Claude Code's managed settings, on the device or the SSH host. That launcher has to supply the inference credential. Sessions that run on Windows, in WSL or in Cowork do not use it.

**Deployment mode: re-export.** From v4.23118.0, a profile exported from Setup as Third-party only also sets `disableDeploymentModeChooser`, which makes earlier versions hide Claude.ai sign-in too.